An HTTP 403 after an attempt to change a Plugin's served version in a Claude Enterprise organization can come from who owns the Plugin. When the owner is a member and not the organization, the update is not allowed at this endpoint. Only organization-owned Plugins can be rolled back, moved to a later stored version or pinned with the Plugins API's Update Plugin operation, `POST /v1/organizations/plugins/{plugin_id}`.